**Claude Managed Agents for Amazon Bedrock: what it handles and what it is for**

An agent that runs for hours usually needs two things built for it: an environment in which to run and a way to save its progress. Claude Managed Agents for Amazon Bedrock removes that building work from the team, because AWS operates the service that handles both. Anthropic announced the offering at AWS re:Invent as a public preview in which teams build and run agents that can work for hours at a time, and in which AWS also processes the data.

Governance stays with familiar tools. Teams build with Claude Managed Agents under the AWS governance controls they already use, among them IAM, which manages agent access, and CloudTrail, which logs activity.

Anthropic describes Claude Managed Agents as ideal for long-running, complex work that spans many systems, and it illustrates this with three hypothetical cases:

1. A manufacturer could build an agent that moves a decades-old system to a modern language while the company's engineers review the changes.
2. A financial services firm could have an agent test controls ahead of an audit and report what needs fixing.
3. A software company could build agents into its own product for its customers. In a project management tool, for instance, an agent would draft a campaign brief from a project's tasks and files and then return it for review.

One limit applied at the time of the announcement. Enterprise Frontier Safeguards (EFS), the misuse-detection offering whose automated safety monitoring analyzes data stored on customer-controlled infrastructure, did not cover Claude Managed Agents sessions.